**Q: We're a big department with a bunch of sub-agencies that like running their own shops. I'm guessing Claude for Government lets headquarters hand out the funding while each sub-agency keeps control of its own people. True?**

True. Anthropic built administration in Claude for Government, its platform for federal and state agencies, to match how departments are organized. Department-level administrators allocate prepaid usage to sub-agencies, and each sub-agency manages its own users. There is also layered configuration, which sets defaults for sub-agencies. Those defaults include what Claude can connect to and which features are available. Headquarters can therefore distribute prepaid usage while day-to-day user management stays with each sub-agency, under the defaults that layered configuration sets.